A 404 from `GET /v1/organizations/connectors`, the Claude API endpoint that lists an organization's Connectors (remote MCP servers), can come from a missing header, because the beta endpoint then behaves as though it did not exist. The example call passes three headers:

```bash
-H 'anthropic-version: 2026-10-21' \
-H 'anthropic-beta: ce-connectors-2026-09-16' \
-H "Authorization: Bearer $ANTHROPIC_API_KEY"
```

The key travels in `Authorization` as a bearer value, and the header whose absence causes the 404 is `anthropic-beta: ce-connectors-2026-09-16`. Access is limited to Claude Enterprise organizations, excluding Claude Console organizations and any with HIPAA readiness enabled.